To check a checkbox in a fillable PDF with the research-agent pdf skill (anthropics/claude-agent-sdk-demos), Claude supplies the field's `checked_value`, for example "/On". For a radio button group, it supplies one of the `value` entries listed in `radio_options`. Such values are recorded beside a `description`, a `field_id` matching the output of `extract_form_field_info.py`, and a `page` matching field_info.json:

```
{
  "field_id": "last_name",
  "description": "The user's last name",
  "page": 1,
  "value": "Simpson"
}
```

The skill's FORMS.md calls the file holding these entries `field_values.json`.